Noor writes the on-call alerts for an engineering group. When automatic checks on Claude requests get suspended, she wants the page to say whether people are being let through or turned away. The `inference_hooks_circuit_breaker_tripped` activity in the Compliance API feed (`GET /v1/compliance/activities`) has the fields she needs. It is recorded when failing calls to the organization's Inference hooks endpoint, which inspects requests, cross a threshold.

`fail_mode` is the failure handling in effect at the trip: `"fail_open"` means requests proceed uninspected, and `"fail_closed"` means they are rejected. `trigger_reason` is currently always `"webhook_error"`, meaning repeated failures of calls to the endpoint. The optional `surface`, such as `"claude-ai"` or `"claude-code"`, names the product surface of the request whose failure tripped the breaker. Since `surface` can be missing or null, her alert template includes a fallback.